A new Claude Code spend limit can apply to one member or act as the default for a whole workspace, and the Compliance API activity feed (`GET /v1/compliance/activities`) logs both cases under one type. The optional `account_id` separates them: a user's tagged ID identifies the member, while a workspace-wide default has null there. Despite the word "member" in its name, the type covering both is `workspace_member_spend_limit_created`.